**Web search disabled by our admin: where does the error show up?**

*My handler looks inside `web_search_tool_result` blocks for error codes. I assumed that if our admin switches off Claude's web search, I'd catch it there. Right?*

No, that case never reaches a search result block. When an administrator has disabled web search for the organization in the Claude Console, a Messages API request that includes the web search tool fails as a whole. You get an HTTP 400 with the type `invalid_request_error`, and the message says that web search is not enabled. Handle it where you handle failed API requests, separately from the code that reads error codes inside search results. To get the request working with the tool, the administrator has to enable web search again at platform.claude.com/settings/capabilities.